To forecast costs for a wine-cellar inventory agent on Claude Opus 5.6, a developer counts the words in the one-line notes shown between lookups and adds that small figure to the estimate. The estimate will run low.

Those notes are progress updates, a beta feature of the Claude Messages API enabled by setting `thinking.display` to `"updates"` and sending the beta header `thinking-display-updates-2026-08-18`. Each one arrives as a thinking block, and the text inside it is only a summary of a fuller note. Billing follows the fuller note: progress updates are charged as output tokens at their full length. The charge is the same whether the app puts the update on screen or never displays it.

The forecast should therefore come from the usage fields that the API reports, since the visible text understates what is billed.